**Web fetch in a Cowork task on your computer**

Web fetch lets Claude retrieve a web page and read it during a Cowork task that runs on your computer. Links fall into two groups: Claude fetches some without asking, and it asks you before it fetches any other link. This is how the latest version of Claude Desktop works. Earlier versions can differ, tasks that run in the cloud can differ, and not every account has the prompt.